**Q: Someone changed our Claude Code server-managed settings last week. Can we get an audit trail of changes like that, and how do we turn it on?**

Yes, there is an audit trail. Server-managed settings are the Claude Code configuration that an Owner or Primary Owner of a Claude for Teams or Claude for Enterprise organization edits in the claude.ai console, under Organization settings > Claude Code > Managed settings. Changes to them produce audit log events, and you can reach those events in two ways: through the compliance API or through audit log export. To get access, contact your Anthropic account team.